At a car-rental company, the booking system accepts calls from a fleet-scheduling agent only when the agent presents a signed proof of who it is. The team is drafting a plan to self-host and wants to know who will do the signing once the agent leaves hosted Claude Managed Agents.

On the hosted service, that proof comes from workload authorization grants that Anthropic signs. Those Anthropic-signed grants aren't available on a self-hosted Claude Managed Agents server, because the self-hosted server is its own token issuer.

The plan should therefore have the server sign a token for each agent. The fleet-scheduling agent gets a token signed by the company's own server, and so does any other agent that needs one. Any part of the booking system that assumes Anthropic is the signer belongs on the migration checklist.